An equity research associate has to show how a listed retailer is priced relative to similar businesses. His senior wants the result in a spreadsheet, with operating figures and valuation ratios side by side and statistics that place the retailer within the group.

That deliverable is a comparable company analysis, or "comps", and the Pitch Agent plugin for Claude has a component for it called `comps-analysis`. The plugin's marketplace listing says it builds "institutional-grade" comparable company analyses, which is the listing's own description. The analyses contain three kinds of content: operating metrics, valuation multiples and statistical benchmarking. They come in Excel/spreadsheet format, which suits the senior's request. Public company valuation appears among the uses that the listing names, so a listed retailer falls within what the component is presented as handling.